For sending and managing SMS, WhatsApp, and RCS messages, the Claude marketplace lists a plugin that covers those three messaging channels together. That plugin is named Sent, and the messages are sent and managed with Sent itself. Someone looking for it among the marketplace's plugins can find its page at the address claude.com/marketplace/plugins/sent.